**I mistyped a URL in Tunnel OAuth configuration. Where's the edit button?**

*Our Owner added the connector for an MCP server behind our Claude Enterprise tunnel, and now we've spotted a typo in the token endpoint. How do we fix it?*

There's no way to edit it. The values in that connector setting are locked once the Owner adds the connector. The fix is to remove the connector in **Organization settings > Connectors** in claude.ai and add it again with the right value.

Removal has a cost, because every member has to connect again afterward. The same applies when you first adopt the setting for an MCP server that already has a connector: that connector must be removed before the new one is added. Check each value before handing it over.